**Callers get HTTP 500 from my MCP tunnel. cloudflared logs `No ingress rules were defined`. Manual credentials, Docker Compose. Cause?**

cloudflared, the agent that holds the outbound connection to Anthropic's tunnel edge, has no local target to send requests to. In the manual-credentials setup that the mcp-tunnels plugin's `/create-docker-mcp-tunnel` command builds, no ingress rules are pushed from the server side, so the target has to be set in your Compose file. Make sure the cloudflared service has both of these settings:

```yaml
    command: tunnel --no-autoupdate run --url http://localhost:8080
    network_mode: "service:mcp-proxy"
```

The `--url http://localhost:8080` flag names the target, and `network_mode: "service:mcp-proxy"` shares the network namespace of mcp-proxy (Anthropic's proxy container) so that `localhost:8080` reaches it. Then run `docker compose up -d`.